**A proxy answering in place of the server for Claude Code Remote Control**

A proxy can respond to Claude Code in the server's place, and the host to verify in that case is `api.anthropic.com`. Confirm that the proxy or the network allows it through, and afterwards rerun `claude remote-control`, the command that starts Remote Control. Claude Code flags the situation with the text `The answer was not the server's. A proxy may have answered in its place.`